A backend engineer at a logistics company has a large change to make, one that touches many parts of the codebase. He would rather state the outcome he wants than break the job into tasks and shepherd each one himself.

Claude Code's redesigned projects, which Anthropic released in beta on September 17, 2026 for select Pro and Max Claude Code users, divide the labor that way. The user describes what needs to get done, and Claude manages the work in four steps. It scopes the request. It runs parallel threads, which are separate lines of work going at the same time. It reviews what comes back from those threads. Finally, it assembles the result. The engineer's part begins with a description of the goal, and the coordination of the threads falls to Claude.